MCP tunnels are the means by which AI agents can reach MCP servers that sit behind an organization's firewall. An MCP server is the side of the Model Context Protocol (MCP) through which an application makes its tools and data available to AI. Anthropic mentions the tunnels in its article "What is Model Context Protocol? Connect AI to your world," dated October 31, 2025.